**Why a template is never used unchanged**

Response deadlines in a templated legal reply have to be worked out from the date the inquiry was received. Names, dates and reference numbers must also be correct, the facts of the particular situation must be included, the jurisdiction and regulation must be the ones that apply, and the signature block and contact information must be appropriate. All five are mandatory for every templated response under the heading "Required customization" in `/legal-response`, the template-response skill of Anthropic's Legal Productivity Plugin.